The trust domain setting `jwt.token_ttl` in Idira Secure Workload Access (SWA) has an upper limit when the domain is used with Claude Workload Identity Federation: `3600` seconds. A value of `3600` or anything lower is fine. JWT-SVIDs, the JSON Web Tokens that carry a workload's SPIFFE ID, are rejected by Anthropic by default if they last longer, so adjust the setting ahead of the federation setup.